# Design note: an inventory script for connectors, telemetry and webhooks (Anthropic Python SDK, beta)

This note covers a script that gathers an organization's lists through `client.beta.organization`, the beta organization API of the Anthropic Python SDK. Two things shape the design: whether a list needs a parent ID, and which page type it returns.

| Method under `client.beta.organization` | GET path | Returns |
|---|---|---|
| `connectors.list(**params)` | /v1/organizations/connectors | `SyncPageCursor[BetaConnector]` |
| `connectors.rbac_roles.list(connector_id, **params)` | /v1/organizations/connectors/{connector_id}/rbac_roles | `SyncPageCursor[BetaConnectorRBACRole]` |
| `connector_requests.requesters.list(directory_connector_id, **params)` | /v1/organizations/connector_requests/{directory_connector_id}/requesters | `SyncPageCursor[BetaConnectorRequestRequester]` |
| `telemetry_destinations.workspaces.list(destination_id, **params)` | /v1/organizations/telemetry_destinations/{destination_id}/workspaces | `SyncPageCursor[BetaTelemetryDestinationWorkspace]` |
| `webhooks.list(**params)` | /v1/organizations/webhooks | `SyncPage[BetaOrganizationWebhookEndpoint]` |

**Parent IDs.** Three of these lists are nested, and each names its parent differently. A connector's RBAC (role-based access control) roles need a `connector_id`, the requesters of a connector request need a `directory_connector_id`, and the workspaces of a telemetry destination need a `destination_id`. The script keeps those three names distinct in its own functions.

**Page types.** The webhook list is the exception in the table. It returns `SyncPage`, while the connector and telemetry destination lists return `SyncPageCursor`, so one type annotation does not cover all five.

**Single connectors.** The `connectors` resource has one method besides `list`. When the script needs one record, `retrieve(connector_id, **params)` returns a `BetaConnector` from GET /v1/organizations/connectors/{connector_id}.

**Out of scope.** The script only reads. Removing a webhook endpoint that the inventory turns up is a separate step, done with `webhooks.delete(webhook_endpoint_id)`, which sends DELETE /v1/organizations/webhooks/{webhook_endpoint_id} and returns a `BetaDeletedOrganizationWebhookEndpoint`.